**Configured and provisional reviews compared**

The commercial-legal plugin's vendor-agreement-review skill, from Anthropic's anthropics/claude-for-legal repository, can work from a team's configured playbook or in provisional mode, which a user with no configured profile requests by saying "provisional". The skill says that a provisional review runs normally apart from its generic defaults. The aim is a memo that a lawyer can act on in one pass, where every issue has a severity, an explanation of business impact, a proposed fix in specific redline language rather than "consider revising," and an escalation call if one is needed.

| | Configured | Provisional |
|---|---|---|
| Basis for findings | The `### Sales-side playbook` or `### Purchasing-side playbook` section that matches the company's side | No playbook; common risks flagged from first principles |
| Assumptions | The team's practice profile | Middle risk appetite, lawyer role, US jurisdiction |
| Marking | The output notes which side was applied | `[PROVISIONAL]` on the reviewer note and every finding block |

In provisional mode the output also ends with a note that this was a generic run and a recommendation to run `/commercial-legal:cold-start-interview`.

The skill names four examples of what a first-principles pass should catch: unlimited liability, the absence of a data-breach carveout, uncapped indemnity, and auto-renewal without notice.

A third situation differs from both columns. The playbook side that a contract needs may be marked `[Not configured]`. For that case the skill tells Claude to stop and direct the user to `/commercial-legal:cold-start-interview --side <side>`, which must be run before the review can proceed.